Identity profiles for @Claude are managed at claude.ai → admin settings → **Claude in Slack** → **Profiles**. That location is given by the `config-guide` skill of the `claude-tag-troubleshoot` plugin. A profile is a named, reusable bundle of policy that can contain network rules, credentials, GitHub repository permissions, plugins and an optional instructions addendum.